"Provide context and motivation" is a core technique in Anthropic's article "Best practices for prompt engineering for 2026." The article holds that explaining why something matters produces more targeted responses, particularly with newer models that can reason about underlying objectives. Its less effective example is "NEVER use bullet points". The more effective version says the user prefers natural paragraphs because flowing prose is easier to read and more conversational. Knowing the reasoning, the article says, lets the model make better decisions about related formatting choices.